**`stop_reason: "tool_deferred_unavailable"` in Claude Code**

`tool_deferred_unavailable` is a `stop_reason` that can appear when you resume a Claude Code session holding a deferred tool call, meaning a call that a `PreToolUse` hook paused by returning `"defer"`. It says that the deferred call's tool isn't available in the resumed session, for example because the tool's MCP server isn't connected. The `PreToolUse` hook doesn't fire in this case. The result's `deferred_tool_use` field names the tool that is missing.